**Decision guide: full grid, staircase walk, or audit first?**

This guide is for developers reducing the cost of a Claude API app at equal or better quality, with an eval in hand. A cell is one Claude model tier at one effort notch.

**Has the prompt and request config been audited?** If not, neither search is ready. Dated prompt text and legacy request parameters corrupt whatever is compared afterward. Review the prompt and check parameters against the current API surface first. The job is cheap and happens once.

**Is the eval expensive to run?** Then the staircase walk saves money. It begins at the top-left corner of a grid with tiers as rows and effort as columns, and follows the edge of the region that clears the quality floor. It visits about as many cells as tiers plus notches, where a full grid visits tiers times notches, and it avoids the expensive corner.

**Is the eval cheap?** The savings shrink. In one measured program the entire grid came to roughly $20 all-in. Here the reason to walk is pre-registrable discipline more than dollars.

**Is it tempting to skip the search and assume a stronger model at lower effort wins?** Measure it instead. That pattern was observed on ordinary-sized tasks at list prices and is benchmark-dependent, so the app's own eval has to confirm it.